MCP servers and gateways that verify agent tokens from a self-hosted Claude Managed Agents server need somewhere to fetch public keys. That place can't be the server itself, which doesn't offer the keys at the paths those receivers request, but a static web host is enough. Pick a hostname you can hold on to, use `https://`, and leave off any path or trailing slash. The resulting address is the agent identity issuer URL.